**Main agent vs. sub-agent, and tool vs. hook**

The Python Claude Agent SDK workshop (`anthropics/agent-sdk-workshop`) singles out two distinctions that confuse people new to the SDK and gives each a comparison table. The main agent versus sub-agent table compares who defines the agent, who invokes it and whose context window it uses. The tool versus hook table compares who triggers it, whether the model is aware of it and what it is for.